**Q: Exactly which failures get retried for me when I call Claude through the Python SDK? I need the list for our runbook.**

The Anthropic Python SDK automatically retries these:

- connection errors
- HTTP 408
- HTTP 409
- HTTP 429
- any HTTP status of 500 or above

It uses exponential backoff, meaning that the wait grows between attempts, and it makes 2 retries by default. You get this behavior from a plain `anthropic.Anthropic()` client with no configuration. Requests that time out are also retried according to the same `max_retries` setting. For the runbook, note that the count is adjustable: set `max_retries` on the client or through `with_options()`, and use `max_retries=0` to disable retries.